The `configs` map inside a `browser_toolset_20260801` entry of a Claude API request is keyed by member tool name, and it is how a member that is off by default gets enabled:

```json
{"type": "browser_toolset_20260801", "configs": {"javascript_exec": {"enabled": true}}}
```

The example turns on `javascript_exec`. That member runs with the full privileges of the page, so restrict it to browser sessions holding no credentials, and enable it only if your executor implements it and the task needs it.